**I'm nervous about letting a tool near our store listing. Does the aso-audit skill in Claude's AppFollow AI Toolkit plugin rewrite things as it goes?**

No. The aso-audit skill in the AppFollow AI Toolkit plugin is read-only, so it assesses the app and does not edit anything. It runs an ASO audit of one app on either the App Store or Google Play, and it does the work per market. The audit consists of eight scored checks. Among them are listing fill, top terms in the text, terms close to page one, and keyword gaps against search rivals.